**As long as a file is reachable by some chain of links in my Agent Skill, Claude will read all of it eventually, won't it?**

Not reliably. When a file is referenced from another referenced file, Claude might read it only in part, for instance by previewing it with a command such as `head -100` rather than reading the entire file. It then works from incomplete information. The remedy is to keep references one level deep: every reference file gets a link directly from `SKILL.md`, the Skill's main instructions file, so that Claude reads the complete file when it is needed. To audit a Skill, list its reference files and confirm that `SKILL.md` links each one. Any file that can be reached only through a second file needs its own direct link.